# Short-answer practice with model answers: workload authorization grants

Workload authorization grants (WAG) are a beta feature of Claude Managed Agents, available by request. A `wag` credential in a vault lets an agent call an OAuth-protected MCP server as itself.

**1. One agent reads a manager's email, and another triages every incoming support ticket. Which authentication suits each?**

The deciding question is whom the agent acts for. The email agent serves one specific user, so that user's token is stored in a vault. The triage agent serves no individual and suits WAG.

**2. Describe how an access token is obtained, and name who performs each part.**

The developer does a one-time setup: adding the `wag` credential and registering the organization's issuer URL with the MCP server's authorization server. Anthropic handles the rest. As a session calls the MCP server, Anthropic signs a grant, which is a short-lived JSON Web Token identifying the agent and the organization. It submits the grant to the authorization server, gets an access token in exchange, and makes the MCP call with that token.

**3. Two agents use one vault. Does the server see a single identity?**

No. The credential points at a server rather than at a caller. Each grant contains the calling agent's own ID, and each agent is issued a separate access token.

**4. A Go service and a PHP service both create `wag` credentials. What are the fields called?**

Go uses `MCPServerURL` for `mcp_server_url`, `Scope` for `scope`, and `AudTenant` for `aud_tenant`. PHP uses `mcpServerURL` and `audTenant`. For comparison, Java has `mcpServerUrl` and `audTenant`, while C# has `McpServerUrl`, `Scope` and `AudTenant`.